Not every Java program has `ANTHROPIC_API_KEY` or `anthropic.apiKey` set where it runs. When the developer would rather hand the Claude API key to the client directly, the Anthropic Java SDK offers a three-call chain: open a builder, pass the key, then build the client. The chain begins at `AnthropicOkHttpClient.builder()`, the key goes to `.apiKey()`, and `.build()` completes it.

```java
AnthropicClient client = AnthropicOkHttpClient.builder()
    .apiKey("my-anthropic-api-key")
    .build();
```